A tool that must look things up and also modify them in Claude Enterprise generally needs its Enterprise Admin API key to carry both halves of a scope pair. Write and delete scopes don't unlock read endpoints, with `write:ip_allowlist` as the lone exception. Downloading plugin files and then uploading a new version through the Plugins API, for example, calls for `read:plugins` in addition to `write:plugins`.